**When a cost page holds more rows than `limit`**

A page of Claude cost data can exceed the requested `limit`, and a request can name five ordinary dimensions and still add two more. Both behaviors come from a pair of exempt dimensions in the Usage and Cost Analytics API (beta). One expands each row per cost type, `group_by[]=cost_type`. The other expands token cost per token type, `group_by[]=token_type`. The usage endpoint lacks both, and only `GET /v1/organizations/analytics/cost` supports them.